Gustavo teaches a coding club at a community center and plans to walk his group through the command-line chatbot from Claude Academy's course "Building with the Claude API". Several students have extracted the download into different places, and he needs a quick way for them to confirm that their terminals are in the right folder.

He can have them look for three Python files. In the project directory of the starter, `cli_project.zip`, the main files include `main.py`, `mcp_client.py` and `mcp_server.py`. The project is built on the Model Context Protocol (MCP) and has two components: an MCP client that handles user interactions and an MCP server that manages document operations. Once students see those files, they start the application with `uv run main.py` under UV, which is recommended, or `python main.py` under standard Python.